**Q: How do I get Claude Code to send a file that lives outside my project directory to a connected app?**

Expect a prompt. With file transfers through connectors (in beta), Claude Code asks before it sends a file from outside your working folders. It asks even in Auto mode or when the tool is set to Always allow, unless you bypass permissions.

Location determines whether there's an extra step. If the file is outside your home folder or temporary folder, add its folder first with this command:

```
/add-dir
```

After the folder is added, ask Claude Code to send the file to the app.